A developer writing a museum audio-guide backend in Java knows roughly what a class she needs should be called, but her first two guesses at the name fail to import. She wants the exact spelling before she writes the rest of the file.

The Anthropic Java SDK, the Java library for the Claude API, can be inspected with two command-line tools. To search for a class, list the contents of the `anthropic-java-core` jar and filter them by a term. To see the builder methods and other members of a class, point `javap` at the jar and the fully qualified class name.

```
jar tf <anthropic-java-core jar> | grep -i <term>
javap -classpath <jar> com.anthropic.models....
```

The `-i` flag makes the match case-insensitive, which helps when she isn't sure of the capitalization. Both commands are fast enough for locating names during ordinary work.